# Diagnosing a short or unfinished answer from a Claude orchestration agent

These symptoms apply to the main loop in Anthropic's Python orchestration mode example, where `claude-opus-5-6` can fan work out to subagents through a Workflow tool on the Claude API. Each iteration streams one request and then inspects the stop reason:

```python
for _ in range(MAX_MAIN_TURNS):
    with client.messages.stream(
        model=self.model,
        max_tokens=64000,
        system=SYSTEM_PROMPT,
        output_config={"effort": EFFORT},
        tools=[WORKFLOW_TOOL, BASH_TOOL],
        messages=self.messages,
        timeout=REQUEST_TIMEOUT_SECONDS,
    ) as stream:
        response = stream.get_final_message()
    self.messages.append({"role": "assistant", "content": response.content})

    if response.stop_reason == "pause_turn":
        continue
    calls = any(block.type == "tool_use" for block in response.content)
    if response.stop_reason not in ("tool_use", "max_tokens") or not calls:
        text = "".join(
            block.text for block in response.content if block.type == "text"
        )
        return text
```

**A requested tool never executed.** Look in the history for the result `cut off at max_tokens, so not run`. When a response stops at `max_tokens` with `tool_use` blocks in it, none of them is executed. Each receives that `tool_result` with `is_error` true, and the loop makes another request.

**The answer ends mid-sentence.** A response that reached `max_tokens` without any tool call meets the exit condition, so its text blocks are joined and returned as they stand.

**The return value is `(hit the main loop turn limit before finishing)`.** All `MAX_MAIN_TURNS` iterations were used. Tool rounds, `pause_turn` continuations and cut-off calls each consume one.

**The `system` value in logged requests never mentions the mode.** That is intended. `SYSTEM_PROMPT` is fixed for the session, and mode changes are delivered as mid-conversation system messages, meaning `"role": "system"` entries inside `messages`, on the models and platforms that support them.